At a design agency, the administrator who manages the Macs notices that designers connecting their Microsoft accounts in Claude Desktop land in a browser, though she expected the system account picker to handle it.

The agency runs the local Microsoft 365 connector in Claude Desktop on 3P with `microsoftAuthBroker` at `auto`. The connector falls back to the browser when the OS identity broker hits an error that it cannot recover from. On macOS, it also falls back if the broker rejects the app's sign-in request.

Two causes are the most common, so she checks them first. One is a missing broker redirect URI on the local-mode Entra app registration. The other is a missing Extensible SSO configuration profile. After fixing whichever is absent, she has the designers restart Claude Desktop, because the connector stays on the browser flow until the app restarts.